A browser extension explains code snippets, and its backend is adding Claude Haiku 5.5 (`claude-haiku-5-5`). The team plans to copy its existing setup, where the Claude API retries a declined request on another model inside a single call.

That setup is server-side fallback (beta), and it doesn't work on Claude Haiku 5.5. When a safety classifier refuses a Haiku 5.5 request (`stop_reason` is `refusal`), two approaches remain. Client-side fallback, also in beta, is one setting on the SDK client, and each retry is another request. Your own retry is code you write, suited to custom logic. One cost detail also changes. Fallback credit is what a hand-written retry redeems to avoid paying for a second cache write, and a Claude Haiku 5.5 refusal has no fallback credit, so there is nothing to redeem.